Arjun, a QA tester at a podcast app, is writing a log viewer that must label everything that happens in an agent session. He needs one type that covers every possible entry and a value he can sort entries by.

The beta Managed Agents API on Amazon Bedrock provides both. `BetaManagedAgentsBedrockSessionEvent` is the union type for all event types in a session. Its variants include `BetaManagedAgentsBedrockUserMessageEvent`, `BetaManagedAgentsBedrockUserInterruptEvent` and `BetaManagedAgentsBedrockUserToolConfirmationEvent`, plus 34 more.

`BetaManagedAgentsBedrockSessionEventType` is the `type` of a session event. Its values include `user.message`, `user.interrupt` and `user.tool_confirmation`, plus 33 more.

The two names are easy to confuse, but one describes a whole event and the other only its `type`. Arjun models each log entry as a `BetaManagedAgentsBedrockSessionEvent` and groups the entries by their `type` value.